**Q: I work on LLM products, and our models handle easy prompts fine but stumble on harder ones. Did Gamma hit the same wall before it tried Claude?**

Yes, Gamma saw that pattern. Once it was clear that the AI generation flow was a primary driver of the presentation platform's growth, the team examined data on its initial large language models (LLMs). Anthropic's customer story reports that those models performed well on simple tasks, such as one-line prompts in English, but struggled with advanced ones, such as turning a long document into a presentation. User feedback on advanced use cases was about 50% positive and 50% negative. "That's an F," said co-founder Jon Noronha. "So we were on the lookout for ways to improve."